**Log files that travel with the plugin**

Elena's plugin keeps a running log and a small state file beside its scripts, because that was the easiest place to write. A server administrator mentions finding copies of both on a machine that she connected to last week.

For SSH remote sessions, Claude Desktop copies a plugin's `hooks` directory to the host, including files that a hook wrote there on the device, such as logs or state. Whoever administers the host can read them. The copy stays for at least 30 days after its last use, or permanently if no session starts on that host again.

Elena should have her hooks write outside the plugin's directory, for example in `${CLAUDE_PLUGIN_DATA}`. To stop the copying itself, only device settings are dependable: `allowManagedHooksOnly` or `disableAllHooks` set to `true` in the device's Claude Code managed settings.